**Per-row attempt count**

The attempt count is a value that an eval runner for the Claude API should store on every result row, stating how many tries that row took. It has two uses. First, it allows retries to be excluded from latency figures. Second, it makes "attempts run vs attempts scored" visible in the eval's own data. A runner that retries transient errors such as 429 and 529 without recording this number leaves the bill as the only place where the extra attempts appear.